Last spring, a landscaping contractor's new crew member spent his first morning standing around because his gear had not arrived and nobody had been told to show him the work. The contractor is hiring again.

In Anthropic's Small Business plugin, the hiring-screener skill's onboarding checklist addresses both problems. Its equipment group covers tools, a laptop or tablet, uniforms, PPE (personal protective equipment) and a vehicle, all ordered with enough lead time that day one is not spent waiting. Its people and schedule group lists who the hire reports to, who they shadow in week one, the day-one schedule hour by hour, and introductions to everyone they will work with.

Because every checklist line has an owner and a date, the gear order and the shadowing assignment each belong to a named person.